**Calling Claude Code from CI, git hooks, or a shell loop**

A CI job, a git hook, or a loop in a shell script needs a command that does its work and returns, with no interactive session left open. Claude Code supports that by taking a prompt on the command line, running a single time, and exiting. The form to use puts the prompt in quotes after the `-p` flag:

```bash
claude -p "prompt"
```